Greptile is a small software company based in North America, led by co-founder and CEO Daksh Gupta. It builds AI agents that review pull requests, the proposed code changes that engineers submit for review, with full context of the codebase. According to Anthropic's customer case study on Greptile, the company serves more than 2,000 organizations. They range from startups to enterprises such as NVIDIA, Brex and Coinbase, and their engineering teams use Greptile to catch bugs and anti-patterns before code ships to production.